Three checks let a developer confirm that PKCE code for Zoom OAuth works. One looks at whether the code_verifier (the random string) and the code_challenge (its hash) have the right format. Another hashes a known verifier with SHA256 and compares the output with its known challenge. The last uses curl to try a token exchange at `https://zoom.us/oauth/token`. This set of tests comes from the guide to PKCE, or Proof Key for Code Exchange, in the partner-built Zoom plugin within Anthropic's knowledge-work-plugins repository.